Activation is the percentage of new users who reach the moment where they first experience a product's core value, as defined by the metrics-review skill in Anthropic's product-management plugin. To choose the activation event, the skill compares retained users with churned users and asks what actions the retained group took that the churned group did not. The event should be strongly predictive of long-term retention and achievable within the first session or first few days. Its examples are creating a first project, inviting a teammate, completing a first workflow and connecting an integration.